The owner of a bicycle shop has two larger jobs in mind. He wants a reusable program that gathers items from a supplier's online catalog, and he wants a broad collection of web material on one subject. He doesn't know what to say to his coding agent to start either job.

In the Bright Data plugin for Claude Code, each job has its own kind of prompt. "Build me a scraper for product listings on this site" launches the guided scraper builder, a skill that leads the user through a 6-phase workflow for creating production-ready scrapers. For the second job, a prompt like "Use Bright Data MCP to search and scrape results about renewable energy" orchestrates the full suite of 60+ MCP tools for complex data collection workflows. The shop owner would replace "renewable energy" with his own topic.